**Our red team and our security operations staff need different CVP levels. Can one company do that, or is it one tier for everybody?**

Different parts of a company can hold different Cyber Verification Program (CVP) tiers. How you set it up depends on your account structure.

If your company runs several Claude organizations, each one needs its own application.

Inside a single organization, you divide access by assignment. Claude Console assigns programs by workspace, and Claude Enterprise assigns them by role, so your red team and your security operations staff can sit in different workspaces or roles. Team plans are the exception, because they can't split access between users.